**Q: My pipeline lowercases every identifier before sending. Harmless for Slack IDs in the Claude Tag API, I assume?**

It breaks them. The Claude Tag API, a beta for Claude Enterprise organizations, checks Slack's own IDs wherever they appear: in a query parameter or under `slack` in a request body. The request returns `400` if the ID does any of these:

- Starts with the wrong letter (channels use `C` or `G`; workspaces use `T`, or `E` for a Grid)
- Contains something other than capital letters and digits after its first letter
- Runs longer than 32 characters

Lowercasing puts disallowed characters into the ID, so exempt these values from that step. An API-issued `slch_` or `slws_` ID in those places fails the first rule.